# Troubleshooting: common misreadings of the MCP Antitrust Policy

These entries are for participants in and contributors to the Model Context Protocol (MCP) project. "Project Meetings" are project-related or sponsored meetings, conference calls, and other forums.

**Assumption: "We only shared margins, never prices."**
The prohibition reaches data that bear on prices, including profits, margins, and cost. It also covers a company's current or projected prices, price changes, differentials, markups, discounts, allowances, and terms and conditions of sale such as credit terms. Talk about the whole industry is no safer, because industry-wide pricing policies and price levels are barred too. The rule applies in fact or appearance.

**Assumption: "Warning peers about a supplier or customer is harmless."**
In Project Meetings, participants must not discuss matters about actual or potential individual suppliers that might exclude them from any market or influence how firms do business with them. Matters about actual or potential customers are barred when they might influence firms' business conduct toward those customers.

**Assumption: "An MCP specification lets us block products that ignore it."**
MCP may set standards, technical requirements, and specifications. Participants still shall not try, directly or indirectly, to stop any firm from manufacturing, selling, or supplying a non-conforming product. They also shall not enter agreements that prohibit or restrict any participant from establishing or adopting other requirements.

**Assumption: "Only state and federal law matters."**
Participants use their best reasonable efforts to comply with all applicable state and federal antitrust and trade regulation laws, and also with the applicable antitrust or competition laws of other countries.